**Our company is on Claude Enterprise. I already have the `write:members` scope, so can I switch a colleague to the `managed` role through the API? And which other roles can I set?**

The `write:members` scope alone is not enough for that change. Setting a User's role to `managed` with the Claude API's beta Update User endpoint (`POST /v1/organizations/users/{user_id}`) requires the `write:rbac_groups` scope in addition to `write:members`, so you need both.

As for the choices, a Claude Enterprise organization accepts two values for `role`: `user` and `managed`. The roles `developer`, `billing` and `claude_code_user` belong to the list that Console and API organizations accept, not to the Claude Enterprise list.